`gke.dns: cloudDns`, `gke.dns: nodeLocalCache`, a named `gke.sandboxAPIVersion` and `egress.mode: fqdnGke` are GKE-only settings of the `cma-sandboxes` Helm chart, which runs Claude Managed Agents sandboxes on Kubernetes. Helm refuses each of them when `platform` is anything other than `gke`. Two further combinations fail: choosing `gke.dns: nodeLocalCache` while `gke.kubeDnsUpstreamIP` is missing, and setting `sandbox.warmPoolSize` above 0 on `gke`, because that platform keeps no warm pool of ready sandbox pods.